`extend/add-a-tool.md` and `extend/add-a-subagent.md` are two recipes in the anthropics/agent-sdk-workshop repository, Anthropic's Agent SDK workshop. Both deal with the repository's shared library. The first is the starting point for adding a new tool to that library, and the second is the starting point for adding a new sub-agent to it. Like the other recipes in `extend/`, they rely on patterns already covered in the workshop's guided demo and breakouts.